**How an MCP client and server agree to use Tasks**

Capability negotiation is the first step before a Model Context Protocol (MCP) server answers a request with a task handle, and both sides take part. The server lists the extension among the capabilities it exposes through `server/discover`. The client declares support in its per-request capabilities, inside the `_meta` of the request's `params`:

```jsonc
"_meta": {
  "io.modelcontextprotocol/clientCapabilities": {
    "extensions": {
      "io.modelcontextprotocol/tasks": {},
    },
  },
}
```

Both declarations name the MCP Tasks extension by one identifier, `io.modelcontextprotocol/tasks`.